**One configuration for a mixed fleet**

A game studio's artists use Windows PCs while its backend developers use Macs and Linux machines. The device administrator keeps two nearly identical Claude Desktop configurations, only because the program that supplies inference credentials sits at a different path on Windows.

That program is the credential helper, named by `inferenceCredentialHelper`. Claude Desktop v2.2553.0 (2026-09-17) added `inferenceCredentialHelperWindows` for third-party (3P) deployments. Its value is the absolute path of the credential helper executable on Windows devices, and it is used there instead of `inferenceCredentialHelper`.

He merges the two configurations into one. He puts the macOS or Linux path in `inferenceCredentialHelper` and the absolute Windows path in `inferenceCredentialHelperWindows`. The same configuration can then serve Windows devices and macOS or Linux devices.